Two runs of business-rule extraction over the same legacy code can come back with different rules, because a model performs the extraction. For that reason the README of Anthropic's Code Modernization plugin for Claude Code says to handle the resulting `BUSINESS_RULES.md` as reviewed output rather than as a deterministic build artifact. Some things stay fixed: each rule corresponds to one business decision rather than to one branch, and every heading is written as `### RULE-NNN: <name>`.